# Troubleshooting: Claude Code says it is "about to read" an API that you denied

**Applies to:** Claude Code's `/ship` and `/steward` commands on GitLab, Bitbucket, and Azure DevOps (v2.1.348 or later). `/ship` opens and reviews a pull request and then watches it for failing checks and feedback. `/steward` skips the review on an open pull request.

**Symptom:** The host is listed in `sandbox.network.deniedDomains`, yet Claude Code shows a notice that it is `about to read` the host's API.

**Explanation:** The notice can appear even with the host denied. Claude Code doesn't make the call.

**What to check:**

1. *The entry.* It should hold the host's name with no port. For a server at `gitlab.example.com:8443`, the entry is `gitlab.example.com`.
2. *A missing commit or push.* Denying the host stops `/ship`'s commit and push along with the web API calls, so their absence is expected.
3. *Remaining traffic.* Git commands that Claude Code runs itself still reach the host. The setting doesn't cut all contact.

**A change that won't help:** Moving the remote to SSH is no substitute. For its web API reads and writes on these hosts, Claude Code can send your `glab` token, or the token or password that git holds for the repository's HTTPS address, and an SSH remote prevents this only in a limited watch.

**If a watch is running:** Type `/ship terms` or `/steward terms` to see what Claude may do and what limits it. Typed during the watch, it shows the terms for your host. To end the watch, type `/ship stop` or `/steward stop`. When Claude is mid-turn, the watch ends with that turn, so press `Esc` to stop the turn too.